The ticket says "enable asynchronous tools for the helper", so a developer on an escape-room booking site opens the class that defines the assistant and reads through its tool configuration line by line. She is in the wrong file.

In the minimal Claude Managed Agents Java example, async tools are turned on when the session is created, not when the agent is. The agent carries the toolset, while the session, a run that references the agent, carries the async setting. The switch is `.asyncTools(...)` on `SessionCreateParams`, given an empty-built `BetaManagedAgentsSessionAsyncToolsEnabledParams`:

```java
var session = client.beta().sessions().create(SessionCreateParams.builder()
    .agent(agent.id())
    .environmentId(environment.id())
    .asyncTools(BetaManagedAgentsSessionAsyncToolsEnabledParams.builder().build())
    .title("Booking bug triage")
    .build());
```

Her change therefore goes in the code that calls `client.beta().sessions().create(...)`, with the class imported from `com.anthropic.models.beta.sessions`.